**Q: I installed a skill from Claude's directory and it's almost what I need, but I want to change part of how it works. I can't find any way to edit it. Is something broken?**

Nothing is broken. Skills that you install from Claude's directory are view-only: you can use them, but you can't edit their contents.

To get different behavior, make your own version in three steps. Download a copy of the skill, modify that copy, and upload it to Claude as your own skill. The changes go into the copy you upload, since the version installed from the directory can't be edited.